A school's deputy head, Amara, has an open day to organize next month and an AI agent newly available to her staff. She has read about dividing work between people and agents but doesn't know where to begin with her own team.

The "Draft your roster" exercise in Claude Academy's course "Building Effective Human-Agent Teams" gives her three steps:

1. Name a project starting soon and the people on it. For Amara, that is the open day and four staff members.
2. Open the course's roster prompt and fill in its brackets, which ask for the team members, what each is good at, and the project with its deadline.
3. Mark one job she would not hand to an agent yet.

She marks conversations with prospective parents. The course's reason for the exercise is that a learner's own team has the same kinds of jobs.